Jonas adds a spending limit to an agent job that his platform team runs, and the session is never created. The call fails with `model_not_budgetable`.

The limit he is using is a Claude Managed Agents session budget, set through the `budget` field on `sessions.create` under the `managed-agents-2026-04-01` beta header. A budget tracks model token cost at public list prices across every thread in the session, subagent threads included. For a budgeted session, every model the session can run needs a public list price. If one of them has none, `sessions.create` fails with `model_not_budgetable`.

Jonas should therefore check all the models that the session can run and make sure that each has a public list price. Omitting `budget` is not an equivalent fix: that session is uncapped, and a session created without a budget can never gain one later.